**Does Anthropic say the transparency log is sufficient for our obligations, or is that on us to judge?**

That judgment is yours. Anthropic provides the Access Transparency transparency log for your information. It is not designed or certified to satisfy any security, privacy, or regulatory requirement, and you are responsible for determining whether it fits your own obligations. What the log offers is a technical property: a signed, append-only record that lets you verify that no Access Transparency event was removed or altered after being committed. It should not be presented as a certification. The log is in beta, and it is part of Access Transparency, which is available to eligible customers.